One product per string is how Anthropic's car insurance chatbot example, written in Python for the Claude API, organizes what the assistant knows about Acme's policies. A developer who needs to change the list of optional car coverages edits only that string in `config.py` and leaves the electric car text alone. An opening and a closing `<static_context>` XML tag surround the text in both cases. Car coverage lives in `STATIC_CAR_INSURANCE`, printed below, and its electric counterpart is `STATIC_ELECTRIC_CAR_INSURANCE`.

```python
STATIC_CAR_INSURANCE = """
<static_context>
Car Insurance Coverage:
Acme's car insurance policies typically cover:
1. Liability coverage: Pays for bodily injury and property damage you cause to others.
2. Collision coverage: Pays for damage to your car in an accident.
3. Comprehensive coverage: Pays for damage to your car from non-collision incidents.
4. Medical payments coverage: Pays for medical expenses after an accident.
5. Uninsured/underinsured motorist coverage: Protects you if you're hit by a driver with insufficient insurance.

Optional coverages include:
- Rental car reimbursement
- Roadside assistance
- New car replacement
</static_context>
"""
```